The Claude Console steps for using Covered Models with 30-day retention are the wrong procedure for customers of Claude in Microsoft Foundry. Covered Models are models that require 30-day data retention unless the customer qualifies to use them with zero data retention. On Foundry, the procedure to follow is in the support article "Data retention practices for Covered Models" at https://support.claude.com/en/articles/15425996-data-retention-practices-for-covered-models.